**Q: My Claude Code cloud session's image doesn't include the GitHub CLI, so I assumed anything starting with `gh` is off the table. True? We also use self-hosted runners.**

Not entirely. Claude Code 2.1.288, released October 2, 2026, added a built-in `gh api` to cloud sessions whose image has no GitHub CLI. What was added is `gh api` specifically, not the whole CLI.

For self-hosted runners, the same release improved their built-in `gh api`. A refused gh command was changed to print its `gh api` equivalent, which gives you the form to run instead. The `--paginate` flag was made to follow every page of a repository's lists, and a nested `claude` no longer removes the built-in.